"Updated since a given time" is a question the Claude Compliance API answers for cloud-run sessions; "updated before a given time" is not. On the remote session list, `GET /v1/compliance/apps/sessions/remote`, update time can be bounded from below with `updated_at.gte` or `updated_at.gt`, while `updated_at.lt` and `updated_at.lte` have no support. The lower bounds also depend on the sort order. A request that includes one while staying in the default order gets a 400 `invalid_request_error` until it adds `order_by=updated_at`.